Where does the setting go? A developer of a used-car comparison tool knows that Claude can return a short account of its reasoning, and has typed `display="summarized"` beside `model` and `max_tokens` in a draft Python call.

On the Claude API, `display` belongs one level down. It is a key inside the `thinking` request parameter, alongside `type`. Giving it the value `"summarized"` asks for a summary of Claude's thinking. Anthropic's streaming example combines it with adaptive thinking, the `"adaptive"` type, on `claude-opus-5-6`:

```python
with client.messages.stream(
    model="claude-opus-5-6",
    max_tokens=16000,
    thinking={"type": "adaptive", "display": "summarized"},
    messages=[{"role": "user", "content": "Which of these two cars costs less over five years?"}],
) as stream:
    for event in stream:
        print(event.type)
```

The summary text arrives in `thinking_delta` deltas. Claude may skip thinking on a given request, and the stream then begins with text.